**Q: I've been treating a paginated run over `status[]=pending` connector requests as a fixed snapshot, but I just got a duplicate. Aren't results frozen at the first page?**

They aren't frozen. On List Connector Requests (`GET /v1/organizations/connector_requests`, in the beta Connectors API for Claude Enterprise organizations), filters apply again on every page you fetch.

Two effects follow. A Connector Request that gets decided while you page through `status[]=pending` drops out of later pages. One that a member asks for again while you page can appear twice or be skipped.

To handle duplicates, deduplicate on `directory_connector.id`, which identifies a Connector Request because it has no ID of its own. Deduplication can't recover a skipped item, so don't treat a single pass as a complete snapshot.